**Cloud admin here. Someone forwarded me a request for "IDs" for an Anthropic application from a vendor's link. Which IDs, exactly?**

The application in Anthropic's Verification Portal wants IDs for your company's other Claude organizations and for the AWS accounts, Google Cloud projects, and Azure subscriptions that use Claude. For Google Cloud, supply project numbers.

Two more teams get questions. Security names a contact who is reachable 24/7 and is on the company's email domain. Product answers whether people outside the company use a product you built on Claude and whether those people can prompt the model, and provides a link to the product along with a short description.